**Is there a way to label claude.ai projects with our own accounting codes and then see Claude Enterprise costs broken out by those labels?**

Yes. The feature is called project tags, and it is in beta for Claude Enterprise organizations. A project tag is a label your organization attaches to a claude.ai project, for example `cost_code` set to `CC-4410`. You don't adopt a new taxonomy: the tags carry the codes your organization already works with, and they classify Claude Enterprise usage and cost by those codes. Reports then group usage and cost by project tag. Through the Admin API, your own systems can set the tags, so nobody has to apply each label by hand.